**Q: My Claude Code channel sends `meta: { 'run-id': '1234', severity: 'high' }`. Severity shows up on the tag, run-id doesn't, and nothing errors. Bug?**

That's the expected behavior, and the hyphen is the cause. In a `notifications/claude/channel` event, each key in the `meta` param has to be an identifier built only from letters, digits, and underscores. A key with a hyphen or any other character is silently dropped, so you get no warning and the attribute never appears on the `<channel>` tag that Claude reads.

Rename the key with an underscore:

```ts
meta: { run_id: '1234', severity: 'high' }
```

Both entries then arrive as attributes, `run_id="1234"` and `severity="high"`. If your server builds keys from incoming webhook data, convert them to valid identifiers before sending. Channels, the MCP servers that push events into Claude Code sessions, are in research preview.